**Why the MCP tunnel setup token is so short-lived (Claude Enterprise)**

*Setup token only offers 1 or 7 days. Won't the tunnel die next week?*

It won't. A running install of a Claude Enterprise MCP tunnel doesn't need the setup token. The token exists for the tunnel stack's setup component, which uses it to add, view, and revoke the tunnel's certificate authorities (CAs). One day or seven are the two lifetimes that an Owner can select, and once setup is done, an Owner revokes the token. The credential that lets a tunnel client connect and receive requests is a different one, the connect token, which lasts 90, 180, or 365 days. A new setup token comes into play when you replace the CA.